A token count such as `500000` is how an administrator tells Claude Desktop sessions on an LLM gateway how large a window to use for model IDs they don't recognize and would otherwise treat as 200K tokens. That count is the value assigned to `CLAUDE_CODE_MAX_CONTEXT_TOKENS` in the `env` block of each device's Claude Code managed settings. Adding managed settings calls for care, because new ones can take the place of Claude Desktop's policy and its sandbox.